**Q: Our Claude Fable 5 to Claude Fable 5.2 migration runs without errors. Can we keep our old effort tuning and prompts and call it done?**

Three checks remain. First, re-run your effort sweep, which means testing different effort levels on your own evals. Effort controls how deeply Claude Fable 5.2 thinks; it supports all five levels and defaults to `high`.

Second, re-baseline cost and latency. Prices alone have moved: Claude Fable 5.2 charges $8 USD per million input tokens and $40 USD per million output tokens, where Claude Fable 5 charges $10 and $50.

Third, review what you carried over. System prompts, skills and other instructions designed for earlier models need another look now that Claude Fable 5.2 is the model reading them.